An agent built with the Claude Agent SDK sometimes has a tool call stopped with no obvious explanation. Two checks help locate the cause. First, record what every `PreToolUse` callback (the hook that fires before a tool runs) gives back as its decision and reason; any `'deny'` entry points to the hook responsible. Second, look for matcher patterns that are too broad. Leaving the matcher empty applies the hook to every tool, while a pattern narrows it, as in this Python registration where `protect_env_files` is your own callback:

```python
options = ClaudeAgentOptions(
    hooks={
        "PreToolUse": [HookMatcher(matcher="Write|Edit", hooks=[protect_env_files])]
    }
)
```